Can a pre-renewal briefing agent find the hidden risk in mock account A-2201, Pelledryn Data Sciences, when it has no playbooks to consult, or will it merely repeat the usage figures? The Account Intelligence breakout in `anthropics/agent-sdk-workshop`, Anthropic's workshop repository, invites participants to find out by cutting off the agent's access to the sales playbooks. That is done by removing the `knowledge` component.